Thariq Shihipar's example prompt for an implementation plan, from his July 6, 2026 field guide to Claude Fable 5, reads: "Write an implementation plan in HTML, but lead with the decisions I'm most likely to tweak with: data model changes, new type interfaces, and anything user-facing. Bury the mechanical refactoring at the bottom, I trust you on that part." The request fixes both the format, HTML, and the order, placing the choices he expects to revise ahead of the routine work.